**Which Claude Enterprise orgs got the combined chat and Cowork experience automatically, and which were left alone?**

Anthropic calls that combined experience unified Claude, and it turned the feature on by default for eligible existing Claude Enterprise organizations whose admins had not turned it on or off. The default was thus tied to organizations where an admin had made no choice in either direction.

Three kinds of organization kept their current experience: those with HIPAA, those with customer-managed encryption keys, and those with zero data retention for Claude Code. In organizations where the default did apply, members no longer choose between chat and Claude Cowork on web, desktop, and mobile.